Runners' sixteen-week plans in a marathon-coaching app were begun on a mix of Claude Opus 5, Claude Opus 4.8, Claude Sonnet 5, Claude Haiku 4.5 and Claude Haiku 5.5. The developer is assigning each thread a new model.

A move keeps the earlier thinking blocks (replayed reasoning) only if the new model reads the old model's blocks:

- Onto Claude Opus 5.5: kept from Claude Opus 5, earlier Opus, Sonnet and Haiku models, Claude Sonnet 5.5 and Claude Haiku 5.5.
- Onto Claude Sonnet 5.5: kept from Claude Sonnet 5, Claude Opus 4.8, Claude Haiku 4.5, earlier models and Claude Haiku 5.5.

Only the Claude Opus 5 threads are constrained: Claude Sonnet 5.5 would drop their blocks as `model_binding_mismatch`, so they go to Claude Opus 5.5. This holds on every platform offering both models.